Testing how a conversation proceeds from its second turn doesn't require calling Claude for the first one. In the Messages API, the application can author the earlier reply itself, for example by placing `{"role": "assistant", "content": "Hello!"}` between two `user` entries in `messages`. This freedom covers earlier turns. Putting an `assistant` message last makes it a prefill, which Claude 4.5 and earlier models accept unless retired on the platform in use, and which returns a 400 error on all other models.